**Questions after re-enabling the Claude Compliance API**

*We switched the Compliance API back on this morning. Why is last week missing from the Activity Feed?*

The Activity Feed, served at `GET /v1/compliance/activities`, holds organization-wide activity events, and it records new activity only while the Compliance API is enabled. Last week's activity was never written, so no request can return it. Recording started again at the moment of re-enabling.

*Did we also lose the months before the shutdown?*

No. Disabling the API doesn't delete events that were already recorded.

*Then why do a few events from last week show up?*

Check whether your organization is enrolled in Access Transparency. Those events follow a different rule: for an enrolled organization they keep being recorded during the off period, although they are unreadable at that time. The Activity Feed returns them once the Compliance API is enabled again, which makes them the exception to the gap.

*Our connector inventory job couldn't read anything last week. Do we need a new key?*

The off period accounts for it. With the Compliance API disabled, a key can't use its `read:compliance_org_data` scope to read plugins, connectors, or connector requests through the Admin API. Keys can read that data again now that the API is on, so rerun the job first.

*Which key should we use to inspect the feed?*

Any key carrying `read:compliance_activities` can read the organization-wide events. To confirm the scopes of a Compliance Access Key, open the **Keys** section of the API settings page in claude.ai and look at the **Scopes** column. A call that goes beyond a key's scopes returns a 403 whose message lists the scopes the key carries and the ones the endpoint accepts.